Before auditing a small command-line file parser, a student named Tomás writes down "the input file" as its only way in and wonders whether that is too coarse. The Claude Cookbook recipe "The vulnerability detection agent" (April 22, 2026), built on the Python Claude Agent SDK with `claude-opus-4-7`, gives him a finer model. Its refined sample threat model for `canary`, a demo C tool run as `./canary <input_file>`, lists five entry points:

1. the `argv[1]` path, opened with `fopen(..., "rb")`
2. the first 4096 bytes of file contents, dispatched on `buf[0]`
3. the `parse_alpha` payload (`A` prefix)
4. the `parse_bravo` payload (`B` prefix)
5. the `parse_charlie` payload (`C` prefix)

Each parser gets its own row with its own reachable memory. Tomás can practise on the bundled `canary.c`; a real target needs authorization.